**Environment variable credentials on a self-hosted server**

An environment variable credential in Claude Managed Agents lets an agent's commands call a service while the sandbox holds only a placeholder for the secret. A self-hosted Claude Managed Agents server accepts these credentials, provided that its egress gateway is on. That gateway, `cma-egress`, is off by default. The guides for hosted Claude Managed Agents say that such credentials aren't supported with self-hosted sandboxes. That restriction is about the hosted service and does not apply to a server that you run yourself.